A database-cleanup agent built on the Claude API is evaluated in sandboxes, and its team believes each case starts in a fresh one. Nobody has verified that. Meanwhile, the eval runner's dependencies update themselves whenever a teammate reinstalls.

This setup can wreck eval hill-climbing, the round-by-round tuning of a Claude app against a fixed eval. Rounds are comparable only while execution semantics hold still. If the serving platform or the harness changes environment reuse, batching or defaults partway through, a difference between two rounds no longer reflects the team's edit.

Two habits protect the comparison. First, pin the runner and its dependencies for the entire loop. Second, confirm the semantics that the eval depends on from run artifacts instead of assuming them. For this agent, that means inspecting what a run leaves behind to establish that there really was one environment per case.